**A short announcement with the work underneath**

If Claude posts a brief message in a Slack channel saying a scheduled run has begun, look in the thread under that message, because that is where Claude carries out the job. This announcement-plus-thread pattern is the usual behavior, run after run, for a Claude Tag routine that was created at the top level of the channel.